`pending`, `running`, `completed`, `failed` and `canceled` are the five values of `status` on a dream, the research-preview job in Claude Managed Agents that rebuilds an agent's memory store. `pending` means the dream was created and queued. During `running`, the pipeline is processing and `usage` updates as work progresses. `completed` marks a successful finish, with the new memory store in `outputs`. `failed` means the run ended with an error, and `canceled` means the run was canceled. The last three values are the terminal states.